**Q: I've been hunting for the REST endpoint in the Snowflake SQL API v2 that lists tables or manages warehouses and can't find one. What am I missing?**

There isn't one. As the snowflake-api skill's reference in Anthropic's claude-tag-plugins repository lays it out, the whole SQL API v2 is three endpoints:

- `POST /api/v2/statements` submits a statement.
- `GET /api/v2/statements/{handle}` polls its status or fetches its results.
- `POST /api/v2/statements/{handle}/cancel` cancels it.

Browsing the catalog, managing warehouses, managing users and similar jobs are done in SQL. You write `SHOW` or `DESCRIBE` commands, or queries against `INFORMATION_SCHEMA` and `ACCOUNT_USAGE`, and send them through `POST /api/v2/statements` like any other statement.